`terraform_data.first_external_id` is a resource in the Enterprise Frontier Safeguards (EFS) Terraform setup file for a customer-held Amazon S3 bucket. It creates nothing in AWS; it stores the first apply's external ID, built from `organization_id` and any `user_profile_id`, in the Terraform state:

```hcl
resource "terraform_data" "first_external_id" {
  depends_on = [aws_s3_bucket.retention]

  input = local.external_id
  lifecycle {
    ignore_changes = [input]
  }
}
```

A precondition on the bucket policy compares that stored value with the current one. If either id differs, the apply stops with nothing changed, because new role names would cut off Anthropic's access.